A school secretary chats with Claude in its usual window and feels at ease there. Colleagues have told her about agents that carry out tasks, but the examples she has seen involve a dark screen with typed commands, and she would rather not go near it.

Claude Cowork was built with people in her position in mind. Anthropic explained that after Claude Code's 2025 release, some non-technical users took to the terminal, but for others it "remained a slightly intimidating place—a literal 'black box.'" Anthropic's stated reason for building Cowork was to extend the agentic capabilities of Claude Code to the same chat interface people were already using to talk to Claude. She can work with those capabilities in a familiar setting instead of the terminal. Anthropic says Claude Cowork is available to all Claude users.